**Q: Odd one here. A file in the Claude Files API is giving me a 404, and the error says something about expiry. What happened to it?**

The file has passed its expiry time. The Claude Files API responds with HTTP status 404 and the following code when a file's `expires_at` has passed:

```
error_code: "file_expired"
```

From that point the file's content is no longer available. Of the three error codes documented for the Files API, `file_expired` is the only one that uses status 404, since `file_not_downloadable` and `storage_quota_exceeded` both use 400. Its `details` field is a `FileExpiredErrorDetails` object holding the same `error_code`.